Before letting an AI assistant learn her department's habits, a head of legal asks what mistakes it has been told to watch for. The tool is the Product Counsel Plugin (product-legal) in Anthropic's claude-for-legal repository. Its cold-start-interview skill learns a company's risk calibration, meaning what blocks a launch there and what ships.

The skill names three failure modes for Claude to avoid:

1. Inventing a review framework the team doesn't use. If reviews are freestyled, Claude should record that.
2. Mistaking "we've never blocked this" for "this is fine." Sometimes a team has just never hit the issue.
3. Reading PRDs (product requirements documents) instead of launch review docs. The PRD tells what a feature does, while the review doc tells what the lawyer worried about.

Those three points give her specific things to check when Claude shows the calibration table for confirmation.